Copying an existing data directory with `cp` and editing it is the quickest way to give a custom agent something to work on in Anthropic's agent-sdk-workshop. The directory should come from a breakout whose scenario resembles the participant's use case. Shape matters, because every tool category expects JSON files in a specific form. This copy-and-edit route is the one recommended for the Freeform breakout, where no mock data is provided in advance.